The browser part goes fine every time a warehouse IT technician connects Claude Code to an inventory service on the office network, yet the connection fails right afterward:

```text
Refusing to send credentials to non-https token endpoint 'http://192.168.1.50:8123/oauth/token'. OAuth token requests MUST use TLS (localhost / *.localhost / 127.0.0.1 / ::1 are exempt).
```

The service is an MCP server using OAuth, and its token endpoint, where Claude Code requests a token, uses `http://` at a non-exempt address. On the v2 MCP runtime, Claude Code by default stops before sending that request. This happens after the browser sign-in, which explains why that step succeeds, and again whenever Claude Code refreshes the server's token.

At sign-in, `claude mcp login <name>` prints the message after `Couldn't complete authentication for "<name>":`, and `/mcp` shows it under the server's menu. The preferred fix is serving the endpoint over HTTPS.